masnet-mercado-y-precios, a skill in the Masnet plugin for Claude, analyzes prices and the market of Chile's public procurement using Masnet. Its description says to use it when a person asks what price to bid on a line, whether their price is competitive, or how much is paid for a product.